A multi-step procedure for one domain, instructions for handling a particular file format or API, a company's own knowledge, schemas and business logic, and a set of scripts, references and assets for complex or repetitive work are four different kinds of help that a Claude Code plugin can give Claude through a skill. Anthropic's plugin-dev toolkit labels them, in that order, specialized workflows, tool integrations, domain expertise and bundled resources. The four categories come from its skill-development skill, which presents them as what skills provide.